A platform engineer at an online furniture retailer automates every deployment and dislikes steps where someone pastes a token from a web page. She wants the link between Claude and the internal order MCP server to provision itself.

Programmatic access, also called the programmatic flow, fits. With MCP tunnels on Claude Platform (research preview), the setup component, the `setup` binary in the `mcp-proxy` image, does the following:

1. Authenticates to the Tunnels API through Workload Identity Federation.
2. Fetches the tunnel token, which authenticates the outbound connection.
3. Generates a certificate authority (CA) and server certificate locally.
4. Registers the CA with Anthropic.

No long-lived secret is copied by hand. Her prerequisite is a federation rule with the `workspace:manage_tunnels` scope.